Efficiency-first, the approach of beginning on the faster, more cost-effective Claude Haiku 5.5, is best for four kinds of work: initial prototyping and development, applications with tight latency requirements, cost-sensitive implementations, and high-volume, straightforward tasks. It allows quick iteration and lowers development costs, and for many common applications it is often sufficient.